Ranking roles by how much each could remove, a developer at a marina-management startup puts the one with the longest permission list on top. The roles belong to an Amazon S3 bucket held for Enterprise Frontier Safeguards (EFS) on Claude Platform, and the policy is `anthropic-maintenance`.

It can get, put and soft-delete objects (`s3:DeleteObject`), and abort or list parts of multipart uploads. Those grants cover the retained-data folders `slab/`, `media/` and `slab-manifest/`, plus their `safeguards-data/` counterparts. It has neither `s3:DeleteObjectVersion` nor `s3:ListBucketVersions`, so it never removes an object version.

The rest of the list reads inventory reports and the bucket configuration, lists those folders, and uses `kms:GenerateDataKey` and `kms:Decrypt` only through S3. It also holds `s3:ListBucketMultipartUploads`, a call that Anthropic did not make when the Terraform file was written. The grant exists so that a later use needs no update, and the policy should not be edited after applying.